Run-to-run consistency is a separate finding from cost and from average quality when an eval-driven search picks a cheaper Claude configuration, and the three can disagree. For the winner of a measured frontier-hard migration, the cost reduction held firm on fresh runs, and mean quality was comparable to the old-model baseline within noise. Consistency was the weak part: scores on the unchanged configuration ranged from 6 to 11 out of 20, which made it noisier than the baseline it was meant to replace.